Four outcomes are possible when Anthropic reports on an upload's Microsoft Purview labels in the beta file checks of Inference hooks (Claude Enterprise): `not_checked`, `not_applicable`, `unreadable`, and `found`. Allowing or denying on each one is up to the organization, but the rule on its AI security server can't leave `unreadable` or `not_checked` undecided. Should some other value ever appear, the server ought to give it the treatment it gives `not_checked`. The outcome sits in each file frame, the per-upload message to the server, at `file.sensitivity_labels.type`.